An integration that signs people in with Claude and works today could need edits later, since a parameter, an endpoint or a behavior that it relies on can change during the beta. Suitability for production isn't assured either. The terms that govern use are the Service Specific Terms plus your agreement with Anthropic, of which the Commercial Terms of Service is one example. All of this follows from the feature being prerelease software, which Anthropic labels a Beta Service.